The first-contact resolution rate counts the support tickets that are resolved during the first interaction with the customer, expressed as a percentage. In a ticket routing project, whether it uses Claude or no LLM at all, a high rate indicates two things: efficient routing and support teams that are well prepared. Industry benchmarks typically fall between 70 and 75 percent, and top performers achieve 80 percent or more.